A radio-drama producer's agent writes long episode scripts, and the developer has built an outside timer that kills any session whose model response seems frozen. Self-hosted Claude Managed Agents already bounds model calls on the server, with two settings that measure different things.

`limits.stream_idle_timeout` (`CMA_LIMITS__STREAM_IDLE_TIMEOUT`, default `5m`) watches for silence. If a model call's response delivers nothing for that long, the server gives up that one attempt. `limits.model_call_timeout` (`CMA_LIMITS__MODEL_CALL_TIMEOUT`, default `20m`) watches total time. Once a model call has run that long, retries included, the server cancels it.

A script that arrives steadily never trips the idle limit, yet it is still canceled at 20 minutes under the defaults. To drop frozen attempts sooner, lower the first setting. To give very long scripts more room, raise the second. Both go in the server's YAML settings file and need a restart.